`docker compose up --build -d` starts the sandboxes and the rest of the stack during a Docker Compose database restore of self-hosted Claude Managed Agents. Until then, the server has been running without its sandboxes. Start any workers that you stopped before you issue it.

```bash
docker compose up --build -d
```

Run it in your first terminal. The second terminal, where your client points at the server, is the wrong place, because `docker compose` would pass the client's variables to the server.